**Translating a mail administrator's note into self-hosted Claude Managed Agents settings**

An operator of a self-hosted Claude Managed Agents server on Docker Compose asks the mail administrator for SMTP details, so that risk detection can send its alerts. The reply reads:

```text
Server: smtp:465 (smtp.example.com; STARTTLS on 587)
Sender: Agent Server <cma-server@example.com>
Send to: Platform Team <alerts@example.com>
Login: mailer
```

Each line needs a change before it fits the server's `mail` settings.

The short name `smtp` becomes `smtp.example.com`, because Docker Compose deployments need the full hostname in `mail.host` (`CMA_MAIL__HOST`). This required value, a hostname or IP address, carries no port, and the SMTP server's certificate has to match it.

Port 465 is dropped. STARTTLS is the only way the server connects, and it doesn't start when `mail.port` (`CMA_MAIL__PORT`) is `465`. The mail server offers STARTTLS on 587, which is the default, so the operator leaves `port` out.

Both display names are removed. The required sender address, `mail.from` (`CMA_MAIL__FROM`), can't include one, and neither can any entry in `mail.recipients` (`CMA_MAIL__RECIPIENTS`), the required list of addresses that receive every alert.

```yaml
mail:
  host: smtp.example.com
  from: cma-server@example.com
  recipients:
    - alerts@example.com
  username: mailer
```

The login goes in `mail.username` (`CMA_MAIL__USERNAME`), the name that the server signs in with, which has no default. The note gives no password, so the operator asks for it before restarting. A username without `mail.password`, or a password without a username, leaves the server unable to send email, and in some cases it doesn't start either. The password goes in `.env`, in single quotes:

```text
CMA_MAIL__PASSWORD='your-password'
```

For an SMTP server that needs no sign-in, the operator would remove `username` and set no password.